**Filling a conversation sidebar without parsing every transcript**

A history sidebar needs one row per past conversation, and it should not have to parse every transcript in full to get them. The Python Claude Agent SDK builds those rows from file stats and head/tail slices, which are small reads from the start and end of each file. The function that does this is `list_sessions()`, included since `claude-agent-sdk` v0.1.51, and its results carry all the metadata a sidebar needs. A picker typically loads one page and fetches more on scroll:

```python
page_2 = list_sessions(directory=DEMO_DIR, limit=20, offset=20)
```

`DEMO_DIR` names the project directory being listed.